Design and Slides, the beta that Anthropic announced on November 19, 2026, for Claude Desktop with a third-party provider, are off by default. Enabling them is an admin task done for the organization. The admin first turns on Artifacts, and then turns on Design, Slides, or both.